Specifications such as a 1M-token context window, 128K maximum output tokens on the synchronous Messages API, and a May 2026 reliable knowledge cutoff describe Claude Opus 5's limits, but they say nothing about its safety testing. An engineer whose colleague asks for the safety evaluations and deployment decisions behind this model needs a different document. That document is the Claude Opus 5 system card, found at https://www.anthropic.com/claude-opus-5-system-card.